**Q: My understanding is that giving someone a Zoom role uses a different scope from creating the role. Is that correct?**

That's correct. In the Zoom plugin's granular OAuth scopes reference (`skills/oauth/references/granular-scopes.md` in Anthropic's `knowledge-work-plugins` repository), Create a role uses `role:write:role`, while role membership has its own set of scopes. The three membership endpoints under Zoom Account Roles are listed with these unsuffixed scopes:

- Assign a role: `role:write:member`
- Unassign a role: `role:delete:member`
- List members in a role: `role:read:list_members`

Each also appears with `:admin` and `:master` variants. Assigning a role, for example, is listed with `role:write:member`, `role:write:member:admin` and `role:write:member:master`.